**`BetaInputTokensClearAtLeast`**

`BetaInputTokensClearAtLeast` is a small object in the Claude beta Messages API made of two fields. Its `type` field is the fixed string `"input_tokens"`. Its `value` field is a number with a minimum of 0, so negative numbers fall outside the allowed range. An instance with an illustrative value of 5000 is written as follows:

```json
{
  "type": "input_tokens",
  "value": 5000
}
```